# Which List User Activity field answers the question?

Each row from the Claude API endpoint `GET /v1/organizations/analytics/users` (List User Activity, for Claude Enterprise plans, with a `read:analytics` key) carries many counts. Start from the question, then go to the matching path.

**If the question is about shipped code,** open `claude_code_metrics.core_metrics`. Commits are in `commit_count`, pull requests in `pull_request_count`, and code volume in `lines_of_code.added_count` and `lines_of_code.removed_count`. The same object has `artifacts_created_count` and `distinct_session_count`.

**To compare accepted and rejected Claude Code tool actions,** use `claude_code_metrics.tool_actions`. Its four entries, `edit_tool`, `multi_edit_tool`, `notebook_edit_tool` and `write_tool`, each contain `accepted_count` and `rejected_count`.

**For science activity,** `science_metrics` supplies `remote_compute_job_count`, `delegation_count`, `skills_used_count`, `message_count` and `distinct_session_count`.

**For design activity,** `design_metrics` distinguishes projects created (`distinct_projects_created_count`) from projects used (`distinct_projects_used_count`), and adds `distinct_session_count` and `message_count`.

**When the subject is Claude Tag in Slack,** read `claude_tag_metrics.active_message_count`, bearing in mind that the object is optional and covers users with a linked Claude account. The number includes only the messages that made the user active, namely thread posts Claude answered, group direct message asks, direct messages and @-mentions. It cannot serve as a measure of general Slack volume, since other messages go uncounted.

**For web searches or connector file transfers,** stay at the top level of the row, where `web_search_count`, `connector_file_upload_count` and `connector_file_download_count` are found. Two more counts live beside them: `distinct_user_count` and `claude_apps_tagged_request_count`.

Names such as `message_count` and `distinct_session_count` repeat across product objects, so a report column should record the full path, for example `science_metrics.message_count`.